**ScreenShareOption interface (Zoom Video SDK for Web)**

`ScreenShareOption` is the interface that describes screen share options in the Zoom Video SDK for Web. It has three fields, and every one is an optional boolean. `requestReadReceipt` requests a read receipt, `secondaryAudio` shares with audio, and `optimizedForVideo` optimizes the share for video.

```typescript
interface ScreenShareOption {
  requestReadReceipt?: boolean;  // Request read receipt
  secondaryAudio?: boolean;      // Share with audio
  optimizedForVideo?: boolean;   // Optimize for video
}
```